**Auto mode in Claude Code**

Auto mode is the Claude Code permission mode that lets commands run without you approving each one. It is a classifier model that judges actions. The classifier is good at this, but like any judgment call it can be wrong. You can tune what it treats as risky, and your organization can turn auto mode off entirely. For these reasons, "never" rules such as never reading `.env` belong in deny rules or hooks.